**Q: I keep seeing "Grade 3" and so on in safety sections. Which scale does Anthropic's clinical-trial-protocol skill use, and what do the grades mean?**

The skill grades adverse event severity with CTCAE v5.0, the Common Terminology Criteria for Adverse Events. Grade 1 is mild: asymptomatic or mild, with no intervention. Grade 2 is moderate: minimal intervention is indicated, and the event limits instrumental activities of daily living (ADL). Grade 3 is severe: medically significant, involving hospitalization or disabling, and limiting self-care ADL. Grade 4 is life-threatening, with urgent intervention indicated. Grade 5 is death related to the adverse event. These grades appear in protocol Section 8.3.3.1, Severity of Event.